**Q: Half our traffic is trivial stuff like "what time zone is Lisbon in?" Will Claude Opus 4.5 go straight to the answer on those if `budget_tokens` is set?**

It won't. Setting `thinking` to `{"type": "enabled"}` with `budget_tokens` on the Messages API turns on extended thinking, and in that mode Claude Opus 4.5 thinks at the start of each assistant turn. Difficulty doesn't decide whether thinking happens, so the time zone lookup gets a thinking step just as a long proof does.

The amount can still be small, because the budget is a target that the model can stop well short of. For short tasks, start near the 1,024-token minimum. Extended thinking is deprecated, and adaptive thinking is recommended on any model that accepts it.